A systems administrator is about to fix a broken login on an accountant's PC the way he usually does, by wiping the user's profile and letting it rebuild. He first lists what lives inside that profile, and he is unsure whether the AI assistant in Office keeps anything there.

It does. Claude for M365 keeps its data in IndexedDB databases and local storage, two forms of browser storage, and all of it sits inside the signed-in user's operating system profile. The stores include `claude-chat-history` for conversation transcripts, `claude-local-skills` for uploaded skills, and `claude-mcp-gateways` for connector registrations and tokens.

Wiping the profile destroys this data, as does rebuilding or reimaging the device. Anthropic does not back it up, so the accountant's data has to be exported before the administrator goes ahead.